**Only some customers need to be eligible**

Under Enterprise Frontier Safeguards (EFS) on Claude Platform, there is an arrangement in which the whole customer base of an offering can be served, and the eligibility requirement falls on one group alone: customers who store their own safety data and review their own Safety Cases. It applies where your product, and not the customer, settles what Claude can be used for by reliably limiting the instructions, the output, or both. The name for such an offering is non-promptable.